A journal copy editor receives a manuscript whose reference list is uneven. Some entries carry a DOI, others carry a different identifier, and a few give only author, journal, year, volume and page. She needs to confirm that each reference points to a real entry and to make the identifiers consistent.

Claude's PubMed connector covers both jobs. It lets Claude match a citation to its PubMed ID (PMID) for verification and referencing. The editor can write, "Look up this citation: Smith J, Nature 2020, vol 52, page 811," or "Find the PubMed entry for this reference from my bibliography."

The connector also converts between three identifier formats: PMID, PMC ID (the identifier for PubMed Central) and DOI. Where an author supplied a PMC ID and the house style wants a DOI, she can ask Claude for the conversion.